**Q: One-liner to print the server cert's end date for a Helm-installed Claude Enterprise MCP tunnel?**

Pull `tls.crt` out of the `mcp-tunnel` secret in the `mcp-tunnel` namespace, base64-decode it, and pass it to OpenSSL:

```bash
kubectl -n mcp-tunnel get secret mcp-tunnel -o jsonpath='{.data.tls\.crt}' | base64 -d |
  openssl x509 -noout -enddate
```

Keep the backslash in `tls\.crt` as written. If the install has a different install name, substitute it for `mcp-tunnel` in both the namespace and the secret name. Run the check for each install of the stack. With the setup token or "Your own CA" option, working renewal keeps the date about 30 days away or more, and a closer or past date means the certificate expired or didn't renew.